**Sticky routing: which requests qualify**

Sticky routing, the part of server-side fallback (beta) that sends later Claude API requests directly to the fallback model that answered before, applies only to matching requests. A match names the same model and opens with the same `system`, the same `tools` and the same messages. The routing reaches no further than one workspace. Message threads sit outside it entirely: a request continuing a thread doesn't start the routing and doesn't use it.